In Anthropic's claude-for-legal repository, the `worker-classification` skill of the employment-legal plugin treats users whose configured Role is Non-lawyer differently from attorneys. It tells Claude to ask such a user whether the classification call has been reviewed with an attorney. Without an explicit yes, Claude is not to produce a final "IC viable" or "use this classification" output, IC meaning independent contractor. The skill still permits an analysis marked DRAFT for an attorney to review.